**Q: The tunnel page in claude.ai isn't telling me when our server certificate expires. How do I get that date from a Helm install of the Claude Enterprise MCP tunnel stack?**

With a setup token or your own certificate authority (CA), the server certificate's date is in your install. Read it from the Kubernetes Secret:

```bash
kubectl -n mcp-tunnel get secret mcp-tunnel -o jsonpath='{.data.tls\.crt}' | base64 -d |
  openssl x509 -noout -enddate
```

The command pulls `tls.crt` from the `mcp-tunnel` Secret in the `mcp-tunnel` namespace, decodes the base64 value, and has OpenSSL print the end date. If your install has another name, put that name wherever `mcp-tunnel` appears. While the daily renewal works, the printed date stays about 30 days away or more.